`Name`, `Model`, `System` and `Tools` are fields of `anthropic.BetaAgentNewParams`, the Go SDK input for creating a Claude Managed Agents agent through `client.Beta.Agents.New`. Each has its own shape. `Name` is a bare string. `Model` is an `anthropic.BetaManagedAgentsModelConfigParams` struct whose `ID` holds the model name. `System`, the system prompt, is wrapped in `anthropic.String`. `Tools` is a slice of `anthropic.BetaAgentNewParamsToolUnion` values.

```go
params := anthropic.BetaAgentNewParams{
    Name: "Coding Assistant",
    Model: anthropic.BetaManagedAgentsModelConfigParams{
        ID: "claude-opus-5-6",
    },
    System: anthropic.String("You are a helpful coding assistant."),
    Tools:  tools, // []anthropic.BetaAgentNewParamsToolUnion
}
agent, err := client.Beta.Agents.New(ctx, params)
```